**Worked example: moving Claude Code sandbox settings from macOS to WSL2**

Alice copies her Claude Code user settings from a Mac to WSL2, where her home directory is `/home/alice`. Her `sandbox.filesystem` block sets which paths sandboxed commands can read and write:

```json
{
  "sandbox": {
    "filesystem": {
      "allowWrite": ["/tmp/build", "~/.kube"],
      "denyRead": ["~/keys/*.pem", "~/build/**"]
    }
  }
}
```

macOS supports `*`, `?`, and `**` in these lists, while Linux and WSL2 support them in fewer places, so she checks each entry.

*Read entries.* For `denyRead`, `allowRead`, and `ask` for reads, a trailing `/**` is fine, which makes `~/build/**` equivalent to `~/build`. Other wildcards must come after the first directory name of the full path. `~/keys/*.pem` expands to `/home/alice/keys/*.pem`, where the wildcard falls after `home`, so it stays.

*Write entries.* `allowWrite` is an array of path strings with the sandbox path prefixes. It is valid in any settings file, with limits on project and local settings, and leaving it unset keeps the default write access. Her two entries let a build write under `/tmp/build` and let `kubectl` update her kubeconfig. The new machine has no `/tmp/build`, and on Linux and WSL2 an entry for a path that doesn't exist yet does nothing, so she creates the directory first. A file at a path the sandbox protects is one she would edit herself.

*Permission rules.* In a session, the **Config** tab of `/sandbox` warns about one of her `Edit` allow rules, which has a wildcard other than a trailing `/**`. On Linux and WSL2, sandboxed commands can't use that wildcard. She adds the directory holding those files to `allowWrite`. For a deny rule, the paths would go in `denyWrite`.